Running a standalone Claude Console organization with no parent, a two-person recipe app team wants a searchable log of organization events. One of them read that a special key is involved and fears the log is out of reach.

The Activity Feed of the Compliance API supports both key types. A Compliance Access Key and an Admin API key can each retrieve, filter, and paginate the shared feed, provided the key carries the `read:compliance_activities` scope. Standalone Console organizations use Admin API keys, passed in `x-api-key`:

```bash
curl --fail-with-body -sS \
  "https://api.anthropic.com/v1/compliance/activities?limit=1" \
  -H "x-api-key: $ADMIN_API_KEY" \
  -H "anthropic-version: 2026-10-21"
```

The JSON response holds `data`, an array of `Activity` records, along with `has_more`, `first_id`, and `last_id`.